**What a mid-conversation fallback loses**

A conversation can change models partway through, with no error, and continue without the reasoning built up so far. That happens when routing or fallback logic hands a Claude Fable 5.2 conversation to Claude Opus 5 on the Messages API. Plan for every turn after the handoff to lack the earlier model's reasoning, since the API drops Claude Fable 5.2's `thinking` blocks, which Claude Opus 5 is unable to read.